**5,000 tokens per skill, 25,000 tokens in total**

A skill invoked early in a long Claude Code session can vanish from context completely if many other skills were invoked after it. Two limits govern what survives once the conversation has been summarized: the latest invocation of each skill is re-attached with only its first 5,000 tokens, and the re-attached skills together get 25,000 tokens. Claude Code allocates that shared amount newest first, which leaves the oldest skills at risk. The process that applies these limits is auto-compaction.